Marek has used up his free deep reviews on a Pro account, and his next attempt in Claude Code won't start at all.

The cause is billing setup. Ultrareview (`/code-review ultra`, a research preview that reviews code with a fleet of cloud agents) always bills as usage credits outside the free runs, so the account or organization must have usage credits turned on before a paid review can launch. When they are off, Claude Code blocks the launch. Because Marek manages billing for his own account, Claude Code gives him a link to the billing settings where he can enable them; that link appears for users who can manage billing. He can also check or change the setting from his session:

```text
/usage-credits
```

Team and Enterprise plans include no free runs, so the organization needs usage credits on from the start.